# Worked example: personalizing Claude Code in mid-September 2025

Priya was running Claude Code 1.0.112, released September 12, 2025, and wanted the interface to suit her habits. Every feature she used had shipped by that version.

She began with the status line by typing `/statusline`. This customizable line dated from 1.0.71 (August 7, 2025) and let her add her terminal prompt to Claude Code. The data passed to it, called the status line input, had grown since then: session cost info was added in 1.0.85 (August 19, 2025) and `exceeds_200k_tokens` in 1.0.88 (August 22, 2025).

Because she was studying an unfamiliar codebase, she next looked at output styles. Version 1.0.81 (August 14, 2025) had released them with two built-in educational styles, "Explanatory" and "Learning". She picked "Explanatory".

The tips shown with the spinner distracted her, so she used `spinnerTipsEnabled`, the setting that 1.0.112 had added for disabling spinner tips. In the same release, transcript mode had started showing which model generated each assistant message, and she used it to check past replies.

Her last task was editing one of her own slash commands. Typing `@` offered `~/.claude/*` files as suggestions, a 1.0.84 change (August 18, 2025) intended to ease the editing of agents, output styles and slash commands. Two earlier @-mention changes helped as well. Paths containing spaces had worked since 1.0.83 (August 18, 2025), and @-mentions had been accepted inside slash command arguments since 1.0.70 (August 7, 2025).